**Migration slash commands in the Confidence plugin**

The Confidence plugin for Claude Code runs feature flag migrations through slash commands, which the user types in Claude Code. Its listing names one command for each platform that flags can be moved from: PostHog, Statsig, Eppo and Optimizely. Every one of them begins with the prefix `/confidence:migrate-` and ends with the platform's name.

```
/confidence:migrate-posthog
/confidence:migrate-statsig
/confidence:migrate-eppo
/confidence:migrate-optimizely
```